When a model grades another model's free-text answers in an eval of Claude models, it needs written rules that separate right answers from wrong ones, and those rules should be detailed and clear. Claude Academy's example for Meridian, a fictional engineering consultancy, shows one at work: its rules treat it as incorrect to turn an explicitly reassuring routine note in a project report into the top risk. The grading model is known as an LLM judge, and the set of rules it follows is the rubric.